"After P2, scan whiteboards: if fewer than half show a correct representation, pause and remodel with a tape diagram before P3" is the kind of mid-lesson checkpoint a differentiated math plan needs, whereas a vague "Circulate and observe" fails. The exit ticket must be equally concrete: Got it, Almost there and Needs re-teaching each need criteria written for that lesson, not bare labels. Both elements are mandatory in the Formative Check section of the teacher plan defined by the `k12-lesson-differentiation` skill's math reference in anthropics/k12-teacher-skills.